`external_key_id` identifies the customer's own encryption key on the Claude Platform Admin API call that creates a customer-linked Enterprise Frontier Safeguards (EFS) workspace. It is set only if a key was registered for that customer, since the key is an optional part of the setup. The Java SDK calls the field `externalKeyId`, the PHP SDK `externalKeyID`, and the C# and Go SDKs `ExternalKeyID`. Attaching a key is permanent.